During a tidy-up of a media company's cluster, an engineer lists the Secrets in the namespace that links the asset-library MCP server to Claude Enterprise. Several look like installation leftovers, and he wants to know which must stay.

After an MCP tunnel install, these Secrets must not be deleted:

* `tunnel-connect`, whichever certificate option was chosen.
* `tunnel-ca` or `tunnel-tls`, for as long as `values.yaml` names it.
* `mcp-tunnel`, with the **Setup token** or **Your own CA** option, because it holds the certificate authority (CA) key that renews the server certificate.

To judge the second item, he reads the `certificates` block in `values.yaml`. A `caSecret: tunnel-ca` line appears with **Your own CA**, and `serverCertSecret: tunnel-tls` appears with **Your own server certificate**. The setup token's Secret, `tunnel-setup`, is different: a running install doesn't need it.